Responding to a compliance review case on Claude Platform on AWS means calling `POST /v1/compliance/review/cases/{id}/respond`, and IAM allows that call through `aws-external-anthropic:RespondToAccountComplianceReviewCase`. Reading compliance activities at `GET /v1/compliance/activities` depends on a different grant, `aws-external-anthropic:ListComplianceActivities`. Because compliance actions are organization-scoped control-plane operations, all of them, these two included, are Management events in CloudTrail.